**`BetaManagedAgentsGitHubRepositoryResourceParams`**

`BetaManagedAgentsGitHubRepositoryResourceParams` is the beta class in the Anthropic Java SDK that describes a GitHub repository to be mounted into a Claude Managed Agents session. It belongs to the package `com.anthropic.models.beta.sessions`. On its builder, `.url(...)` names the repository, `.mountPath(...)` sets the path where it is mounted, and `.authorizationToken(...)` supplies the GitHub token.

```java
import com.anthropic.models.beta.sessions.BetaManagedAgentsGitHubRepositoryResourceParams;

var repo = BetaManagedAgentsGitHubRepositoryResourceParams.builder()
    .url("https://github.com/org/repo")
    .mountPath("/workspace/repo")
    .authorizationToken("ghp_your_github_token")
    .build();
```